**Q: I'm writing Claude Code hooks and the basic examples aren't enough. Does Anthropic have anything on more involved patterns?**

Yes. The anthropics/claude-plugins-official GitHub repository contains the plugin-dev toolkit, and its hook-development skill includes a reference file, references/advanced.md, titled "Advanced Hook Use Cases." It is meant for sophisticated automation workflows. Among the patterns it covers are multi-stage validation (command and prompt hooks layered together), conditional execution based on environment, chaining hooks through shared state, dynamic configuration from a project file, context-aware prompt hooks that read the transcript, performance optimization through caching and parallel design, and workflows that coordinate hooks across different events. The full path in the repository is plugins/plugin-dev/skills/hook-development/references/advanced.md.